**When no human sits between the turns**

Suppose a task is handed over once, and from then on both sides of the conversation with Claude proceed without a person in the middle. A tool gets picked, code gets executed, the result is observed, and the cycle of observing, deciding and acting repeats. The stopping point comes when Claude decides the work is finished. On the Claude API, this autonomous form of Claude running in a loop is called an agent.